**An uncaught exception can show Claude your directory names**

Say a desktop driver's method fails with a message that names a file on your machine. Claude will read that path: for the computer use tool, the SDK hides local paths neither in error text nor in a tool's returned text, and it cuts both at 4,096 characters. In drivers built on the beta class `BetaAbstractComputerToolset20260801` (Python or TypeScript), catch the exception inside the tool and write a message of your own. Deliver it by raising `ToolError`, or by throwing it in TypeScript.